**Whose rules apply to a prompt after it leaves the app?**

Once a prompt or file arrives at the inference endpoint, the provider behind that endpoint determines how it is treated. An administrator who chose Google Cloud's Agent Platform looks to Google Cloud's data governance documentation, and one who chose Amazon Bedrock looks to Amazon Bedrock's data protection documentation. This provider-by-provider arrangement is how Claude Desktop on third-party (3P) works, 3P being the mode in which the desktop app sends model requests to an inference provider the organization selects.